An in-house gateway can carry the traffic of the anthropics/commerce-agents shopping agent provided that it serves `/v1/messages` with SSE streaming. No platform-specific class is involved for this route in the repository's deployment guide. `ShoppingAgent` receives, as its `client` argument, the standard `AsyncAnthropic` class constructed with a `base_url` and an `auth_token`:

```python
from anthropic import AsyncAnthropic

client = AsyncAnthropic(base_url="https://llm-gateway.internal.example", auth_token="your-token")
```